Three of these four models, Claude Haiku 5.5, Claude Sonnet 5.6, and Claude Opus 5.6, fall back to `medium` when a Claude API request omits effort, the parameter that steers adaptive thinking. The fourth falls back to `high`, and it is Claude Fable 5.2. All four have a listed default, whereas a model shown with no default effort value lacks support for the effort parameter altogether.